**My Claude Code mod's button changes a variable, but how do I get the new value on screen? Do I edit the text element I drew earlier?**

You rebuild the drawing instead. All interactive drawings in a mod follow one render cycle. A callback such as `onPress` changes state and calls `$.ui.invalidate('ui.render')`. Claude Code reruns your `ui.render` hook, which builds a fresh tree from the updated values. Inside that hook, with `count` declared at module level:

```javascript
const { Box, Text, Button } = $.ui.resolve(e)
const redraw = () => $.ui.invalidate('ui.render')
return Box({
  flexDirection: 'row',
  children: [
    Button({ key: 'more', label: 'Add one', onPress: () => { count += 1; redraw() } }),
    Text({ children: ['Count: ' + count] }),
  ],
})
```